The evaluation approach in the Claude Cookbook guide "Summarization with Claude" (August 7, 2024) draws on three kinds of checks for summaries that Claude writes: automated metrics, regular expressions and task-specific criteria. The guide explores them in combination. It observes that the most effective approach often involves a tailored mix of techniques, chosen to suit the particular summarization task at hand.